Claude Cowork's two largest usage categories, according to Anthropic's July 7, 2026 announcement, were business operations and content creation, which together made up roughly half of all usage. Cowork is the product where a user hands Claude a task to complete. Anthropic's examples included reconciling the quarter's spend and drafting the variance memo, turning a folder of contracts into a renewals tracker with the risks flagged, and building a client deck from call transcripts and pipeline data.